AI Fluency for Scientists (beta) is a course on Claude Academy. It is described as a structured program that teaches learners how to approach their work in an AI-fluent way. The course contains 40 lessons and takes about 3 hours in total. It is labeled beta, and it does not offer a completion badge to people who finish it.